**Taking a full inventory of a workspace's stores**

An inventory of every memory store in a workspace, retired ones included, needs one extra option, since the Claude Managed Agents store listing (beta) leaves out archived stores unless asked. The returned objects provide `id`, `name` and `archived_at` for the report. The option to turn on is `include_archived`, set to `true`; Java and PHP developers write `includeArchived`, while C# and Go developers write `IncludeArchived`. In Python the value is `True`:

```python
for s in client.beta.memory_stores.list(include_archived=True):
    print(s.id, s.name, s.archived_at)
```